Downscaling of image input begins later on Claude Haiku 5.5 than on older Haiku models. An image is reduced when it is above 2,576 pixels on its long edge or 4,784 visual tokens, whereas Claude Haiku 4.5 and its predecessors reduce above 1,568 pixels or 1,568 visual tokens. For a 2,000 by 1,500 pixel picture, the visual token cost is about 2.5 times the Claude Haiku 4.5 cost. The higher limits define the high-resolution image tier, and the lower ones define the standard tier.